A live support chat for an internet provider freezes whenever the app condenses a long conversation, and afterward the customer's latest error message survives only as a paraphrase.

On-demand compaction in the Messages API replaces earlier messages with a summary Claude writes at the application's request, and it has a variant for each symptom. Background compaction runs the compaction request while the conversation continues on its full history, then swaps in the summary when it arrives, so the chat keeps going. Keep-tail compaction summarizes the older turns and keeps the last few turns word for word after the summary, so the recent error text stays exact.

For apps using the SDK tool runner, the helper that runs the tool-use loop, the tool runner compaction helper is a method that sends the compaction request once the current turn and its tool calls finish.